**The effort sweep and other post-migration checks for Claude Fable 5.2**

An effort sweep runs your own evals across effort levels, the setting that controls how deeply the model thinks. Re-run it after moving from Claude Opus 5 to Claude Fable 5.2, and establish new baselines for cost and latency. If you keep fast mode (`speed: "fast"`), base the cost figures on fast mode prices. Review the system prompts, skills and other instructions that you carried over too, as they were designed for earlier models.